`javascript_exec` is a member tool of the Claude API's browser toolset (`browser_toolset_20260801`), the toolset through which Claude drives a browser that your application runs. It's off by default and is enabled via `configs`. Whatever it executes runs with the full privileges of the page. For that reason, limit `javascript_exec` to browser sessions that hold no credentials.